**Timeline: one DSAR under the privacy-legal dsar-response skill**

The dsar-response skill in the privacy-legal plugin of Anthropic's claude-for-legal repository orders the handling of a Data Subject Access Request (DSAR) around these points in time.

**Day of receipt.** The response clock begins. Under the skill's "clock-start rule", the trigger is receipt of the request and not the completion of identity verification, unless the applicable regime says otherwise. The clock is not to be tacitly tolled (paused) while identity is checked. If a regime uses a different trigger, that trigger has to be cited, not assumed.

**Same day to 3–5 days after receipt.** This is the target for the acknowledgment letter, the first half of the "two-letter rule". A requester who still has to verify identity reads in this letter that verification does not pause the deadline and that work continues in parallel.

**Well before the first deadline.** If an extension will be needed, the "we need more time" notice goes out at this stage. The skill's reason is short: "Day-of extensions look bad."

**By the statutory deadline.** The second letter, the substantive response, is due. The skill says that most regimes either require or expect a prompt acknowledgment separate from this letter, and it counts a single combined letter sent on day 45 as a process failure even when the content is right.

**Step 6, logging.** DSARs get audited, so the skill calls for a record of three dates (received, identity verified, responded), what was produced or deleted, the exemptions claimed and their basis, and who handled the request. A team that uses a DSAR tracking tool creates the record there. For a team without one, a log file works.